**Q: I penciled in $10 and $50 per million tokens for fast mode. Still right once we're on Claude Fable 5.2?**

Those are Claude Opus 5's fast mode rates. With `speed: "fast"`, Claude Fable 5.2 costs $16 USD per million input tokens and $80 USD per million output tokens.

Take a job with 2 million input tokens and half a million output tokens. In fast mode it comes to $72 on Claude Fable 5.2 ($32 plus $40), against $45 on Claude Opus 5 ($20 plus $25). If your organization has access to Claude Mythos 5.2, its fast mode on the Claude API is priced the same as Claude Fable 5.2's, at $16 and $80.